**Comparison: what each response does to a flagged agent's sessions**

After risk detection in Claude Managed Agents flags an agent, an administrator can take several actions, and each one affects the agent's sessions differently.

**Changing the agent's tools.** Sessions that already exist are unaffected, because each keeps the tools it began with. They have to be handled one by one: interrupt the running ones, then either update each session's tools or archive it.

**Archiving a session.** This is one of the two ways to deal with an existing session. It's irreversible, and the session's files can be lost.

**Pausing the agent.** A pause stops the agent while it's being fixed, and it applies to the agent as a whole. Running sessions stop, and no new session can begin. The sandboxes of all the agent's sessions end, including those of sessions unrelated to the finding.

**Resuming the agent.** New sessions become possible again, and a session that was stopped carries on when its next message arrives. The ended sandboxes aren't restored. If automatic pause is enabled, the agent can be paused again by the next check.

Suppose an agent has five sessions and the administrator pauses it, turns off a tool, and resumes without touching the sessions. All five still have their original tools, and all five have lost their sandboxes. The update of existing sessions belongs between the pause and the resume.